**A colleague attested a control as Failed last month and no one followed up. How do we avoid a repeat?**

*We already send Compliance API Activity Feed events to our SIEM.*

Add a rule on the status `control_failed`, which means that a Security posture control was attested as Failed. Anthropic's sample rule exists so that someone follows up on the control:

```sql
type == "org_security_control_attestation_updated"
AND status == "control_failed"
AND actor.type != "system_actor"
```

Excluding `system_actor` keeps out automatic changes, such as a `lapsed` attestation, which keep the `status`. Rewrite the query in the language of your security information and event management (SIEM) system, and run it over the time since its last completed run by `stored_at`, the time you stored each activity.